A reviewer has a written baseline for an organization's controls but no administrator access to the Console. The baseline lists how long data is retained, whether content is redacted, whether single sign-on is enforced, what the IP allowlist holds, and how long sessions last. Each of those five areas can be checked against the enforced state over HTTP, with a Compliance Access Key carrying `read:compliance_org_data`. The call to make is `GET /v1/compliance/organizations/{org_uuid}/settings`, the effective organization settings endpoint of Anthropic's Compliance API.